**We acquired a company that uses a different identity provider. I assume Claude Enterprise forces them onto ours?**

It doesn't. With centralized management, the Claude Enterprise feature that gives a company one admin console for company-wide settings, you can connect more than one identity provider. Each provider has its own single sign-on and SCIM (directory sync) configuration, so the company you acquired can stay on the provider it already uses. The same capability helps with migrations, since a team can move to a new provider one domain at a time. Anthropic announced centralized management as generally available on November 5, 2026.